**Q: Claude Code mods only change the look of the interface, right?**

No, interface changes are just one of their uses. Mods, the small TypeScript functions that hook into what Claude Code does, can add buttons and panes to the terminal or to the desktop app, but they also reach into the work itself. According to Anthropic, a mod can rewrite a prompt. It can block a tool call, or retry one. It can also redact secrets from the output that a tool returns. Of the uses Anthropic lists, prompt rewriting, tool call control and redaction all concern behavior, and only the buttons and panes concern the display.